After a merger, Priyanka's company is shifting its Anthropic setup into the parent firm's organization. She pointed her Terraform at the new organization, and every command now halts with "Resource belongs to another organization".

The Anthropic Terraform provider raises that error, starting with version 0.2.0, when `organization_id` and the credentials point at an organization other than the one a resource belongs to. State is left as it was, and there are two ways forward.

If the switch was a mistake, she goes back to the first organization's credentials and `organization_id`. If the move is intended, as in her case, she takes the resource out of state with:

```sh
terraform state rm
```

Then she creates the resource in the new organization or imports it there.